A Node.js contractor wants working code that rejects forged requests to a client's Zoom chat bot. The Team Chat webhook guide in the Zoom plugin, a partner-built Claude plugin, supplies `verifyZoomWebhookSignature(req)`:

```javascript
const crypto = require('crypto');

function verifyZoomWebhookSignature(req) {
  const signature = req.headers['x-zm-signature'];
  const timestamp = req.headers['x-zm-request-timestamp'];
  const secretToken = process.env.ZOOM_VERIFICATION_TOKEN;

  if (!signature || !timestamp) {
    throw new Error('Missing signature headers');
  }

  // Construct message
  const message = `v0:${timestamp}:${JSON.stringify(req.body)}`;

  // Calculate expected signature
  const expectedSignature = crypto
    .createHmac('sha256', secretToken)
    .update(message)
    .digest('hex');

  // Compare signatures
  if (signature !== `v0=${expectedSignature}`) {
    throw new Error('Invalid webhook signature');
  }

  return true;
}
```

The contractor sets the secret token in the environment variable `ZOOM_VERIFICATION_TOKEN`. The function joins `v0`, the timestamp and the stringified body into one message and signs it with HMAC-SHA256 as a hex digest. It throws 'Missing signature headers' when either header is absent, throws 'Invalid webhook signature' on a mismatch, and returns `true` otherwise.